**Q: My understanding is that `/diff` in Claude Code only handles one repository per session. I brought in a second repo with `/add-dir`, so I'm out of luck, correct?**

Not on Claude Code 2.1.352 or later. That release added tabs to `/diff` for your session's repositories, and a repository added with `/add-dir` is the example Anthropic's changelog gives. You can run `/diff` and use the tabs to look at the repositories that belong to the session.

The same release covered a second multi-repository case: `/diff` now supports sessions started in a folder that holds several repositories. Both setups, adding a repository with `/add-dir` and launching from a parent folder, are handled as of 2.1.352.